**What date range should I pick when dividing Claude API cost by usage to get a per-token rate? Can I just end it at "now"?**

Don't end it at the current moment. When deriving rates from the Usage and Cost Analytics API, use the same range for `GET /v1/organizations/analytics/cost` and `GET /v1/organizations/analytics/usage`, and follow two rules. First, put both `starting_at` and `ending_at` on UTC midnights. Second, look at the `data_refreshed_at` values that the two endpoints have returned, take the earlier one, and keep `ending_at` at or before it. For example, if one endpoint returned a refresh time of 09:00 UTC today and the other 22:00 UTC yesterday, the earlier value is yesterday's, so the latest valid `ending_at` is the UTC midnight at the start of yesterday.